`CLIENT_ASSERTION_FILE` names the file from which this Python code reads the client assertion for the Linked billing (beta) code exchange. The JSON request also carries the authorization code, valid for 5 minutes, the PKCE verifier, and the same redirect URI used in the pushed authorization request. `httpx2` comes with the Anthropic SDK.

```python
assertion_file = Path(os.environ["CLIENT_ASSERTION_FILE"])

response = httpx2.post(
    "https://auth.claude.com/v1/oauth/token",
    json={
        "grant_type": "authorization_code",
        "code": params["code"],
        "code_verifier": code_verifier,
        "redirect_uri": "https://app.example.com/claude/billing/callback",
        "client_id": "clid_01ABcDeFgHiJkLmNoPqRsTuV",
        "client_assertion_type": "urn:ietf:params:oauth:client-assertion-type:jwt-bearer",
        "client_assertion": assertion_file.read_text().strip(),
    },
    timeout=10,
)
```